# Reconciling two exports of Claude Academy enrollments

An analyst exports enrollments (members' course records) from the Admin API's `GET /v1/organizations/academy/enrollments` in March and again in April, and the two lists differ. These checks explain the differences.

**First, confirm that both exports are complete.** Each response's `next_page` goes into the next request's `page` parameter, with the filters and order unchanged. An export is finished only when `next_page` is `null`.

**Rows that disappeared**

- The person left the organization. The list covers current members only.
- The member deleted their Claude Academy data or their Claude account. Either action deletes the enrollment.

**Rows that appeared**

- The member moved an enrollment from a personal account to the organization, so it now counts toward the organization.
- A course arrived from Skilljar, the former course site. Suppose that a member first brought courses over while signed in to the organization. Those enrollments count toward it, and when any of them does, courses that come from Skilljar later can count toward it as well.

**Rows that are in neither export**

The earlier of two events decides where an enrollment counts. If the member enrolled on Claude Academy first, it counts toward the organization or personal account that was signed in at enrollment. If the member brought the course over from Skilljar first, it counts toward the organization or personal account that was signed in when they first brought courses over. A member who enrolled in a course under a personal account and never moved it is therefore missing from both lists for that course, even as a current member.